People who use a screen reader can have Claude Code drop its decorative borders and animations and print flat text. This output style is called screen-reader mode, and it is off until you enable it, since its key has no value by default. Adding `"axScreenReader": true` switches it on. Claude Code then draws with the classic renderer, so whatever the `tui` setting says has no effect during that time, although attached background sessions keep their fullscreen rendering.